**Pre-launch checklist for a request that uses the advisor tool**

Run through these items before shipping a Claude API integration with the advisor tool (`advisor_20260301`, beta). In this tool, the *executor* is the model named at the top level of the request, and the *advisor* is the model named inside the tool definition.

**Items that can get the request rejected**

- [ ] The advisor is at least as capable as the executor. For example, a `claude-sonnet-5` executor accepts `claude-opus-4-8` as its advisor but not `claude-sonnet-4-6`. An invalid pair comes back as `400 invalid_request_error`.
- [ ] The organization meets the data retention requirement of the chosen advisor, if it has one. Claude Opus 5.6 does. Where the requirement isn't met, the tool's `model` should be `claude-opus-5-5`.
- [ ] On-call notes list both causes above. A bad pairing and an unmet retention requirement produce the same `400 invalid_request_error`, so seeing that error is a reason to check both.

**Items that are optional but should be decided on purpose**

- [ ] `max_uses` was chosen as a per-request number: it caps how many times the advisor is consulted in one request.
- [ ] `max_tokens` on the tool was chosen as a per-call number that covers the advisor's thinking as well as its text.
- [ ] Someone has decided whether to cache the advisor's own prompt. Omitting `caching` leaves that prompt uncached. The field takes the same shape as a cache breakpoint.

A definition that sets all three optional fields:

```json
{
  "type": "advisor_20260301",
  "name": "advisor",
  "model": "claude-opus-5-5",
  "max_uses": 4,
  "max_tokens": 2000,
  "caching": {"type": "ephemeral", "ttl": "5m"}
}
```